**Which Ruby client argument combinations are rejected now?**

Any combination of two or more. In the Anthropic Ruby SDK release for Claude API version `2026-10-21`, the credential arguments of `Anthropic::Client.new` are `api_key:`, `auth_token:`, `credentials:`, and `config:`. Supplying more than one raises `ArgumentError`. A `nil` value counts as not passed.

```ruby
Anthropic::Client.new(api_key: api_key, auth_token: auth_token) # ArgumentError
Anthropic::Client.new(api_key: api_key)                         # sends this key
```

Earlier versions raised only for `credentials:` together with `config:`. For other pairs they sent the key if there was one, and the token if not.

With exactly one argument, the client uses it and never falls back to a credential from the environment or a profile on disk. The platform clients keep their own rules.